An integration that guarantees a tool call by forcing one needs rework before it runs on Claude Sonnet 5.6. On this model, the Messages API can answer such a request with a 400 error, whether the forcing comes from the tool choice value `any` or from `tool`. The fix has two parts: replace the forced setting with an alternative to forced tool use, and limit tool choice to the two accepted values, `auto` or `none`.